**How do I stop a customer from seeing our prompts under EFS?**

Our platform's prompts are something we don't want customers to see. One customer is asking to use their own bucket for Enterprise Frontier Safeguards (EFS) on Claude Platform. What's the way to keep the prompts from them?

**Answer:** Hold the bucket yourself. With a customer-held bucket, their team can read Transcripts (readable copies of prompts and responses) and Safety Cases, which show part of your prompt and instruction text. A customer who holds the bucket and sends requests might also infer text you add, such as your system prompt, tool definitions, and tool results, even when there is no Safety Case. If keeping prompts from that customer is the requirement, your platform should be the bucket holder.